# Operator briefing: reading the logs of the Vercel self-hosted sandbox demo

**Subject.** The Vercel self-hosted sandbox demo in Anthropic's claude-quickstarts repository, in which a Vercel Function drains a self-hosted environment's work queue and starts a runner in a Vercel Sandbox for each session.

**Producing a log entry.** Create a session with `ant beta:sessions create --agent ... --environment-id ... --initial-event ...`, then run `vercel logs <project>.vercel.app`.

**Where output lands.** Lines prefixed `[webhook]` come from the function. Lines prefixed `[runner]`, which begin with `credential=per-session token`, are the Sandbox's own output and are shown under Observability -> Sandboxes in the Vercel project. The first 30 seconds of runner output are also copied into the function's log, so a start-up crash can be seen without leaving `vercel logs`.

**What the webhook setup should look like.** The URL `https://<project>.vercel.app/api/webhook` is registered in the Console (Manage -> Webhooks) for the event `session.status_run_started`, in the same workspace as the environment. The `whsec_...` secret issued there must replace the placeholder in `ANTHROPIC_WEBHOOK_SECRET`, using `vercel env rm` and `vercel env add` for `production`, followed by a fresh `vercel deploy --prod`.

**Missed deliveries.** A webhook delivery does no more than wake the function, which then drains everything queued. One later delivery therefore recovers the missed ones.

**Bad work items.** These are logged and skipped, and the remainder of the queue proceeds.

**A `REFUSED` line.** The function force-stopped a work item that had no per-session secret, which happens because some environments do not issue them. Setting `ALLOW_ENVIRONMENT_KEY_IN_SANDBOX=true` with `vercel env add` makes such items run with the environment key inside the Sandbox. Set it only when all sessions in the environment trust one another.